A bot that merges its own pull requests can land a commit from Claude's PR Steward that nobody has read. The same outcome is possible if GitHub's auto-merge gets enabled once PR Steward is already working, if someone starts it manually where auto-merge is on, or if `.claude/skills/steward/SKILL.md` contains `allow_auto_merge: true` under `steward:`. In all four situations, whether a review must come before the merge is determined by the branch rules in your GitHub repository.